**Q: Once the cash flows are discounted, how does the dcf-model skill get to a price per share I can compare with the market?**

Anthropic's dcf-model skill (anthropics/financial-services repository) uses an enterprise-to-equity value bridge. The present values (PV) of the projected free cash flows (FCFs) and of the terminal value add up to enterprise value. Subtracting net debt, or adding net cash, gives equity value, and dividing by diluted shares outstanding gives the implied price per share. That price is then compared with the current stock price:

```
(+) Sum of PV of Projected FCFs = $X million
(+) PV of Terminal Value = $Y million
= Enterprise Value = $Z million

(-) Net Debt [or + Net Cash if negative] = $A million
= Equity Value = $B million

÷ Diluted Shares Outstanding = C million shares
= Implied Price per Share = $XX.XX

Current Stock Price = $YY.YY
Implied Return = (Implied Price / Current Price) - 1 = XX%
```